**Q: We have `autoModeEnabled` set to `false` in Claude Desktop and everyone works in Manual mode on Bedrock. So our provider doesn't check shell commands from the Claude tab, correct?**

That is no longer correct for most setups. Claude Desktop v19.39161.1 (2026-12-17) changed this so that, even when the managed setting `autoModeEnabled` is `false`, your provider checks the Claude tab's shell commands in Manual mode on these platforms too: Amazon Bedrock, Vertex AI, Foundry, Claude Platform on AWS, and Claude Models on Google Cloud (Anthropic managed). The release listed an exception for Amazon Bedrock only, covering Sonnet 4.5, Opus 4.1, and older models. On Bedrock, the answer therefore depends on which model your users run.